Halfway through building a research helper for a genealogy website, a Ruby programmer types `client.beta.sessions.events.send` from memory to pass an event to a Claude session, then stops to confirm the spelling.

The Anthropic Ruby SDK names this method `send_`, with a trailing underscore. The full path for sending session events is:

```ruby
client.beta.sessions.events.send_
```

It lives under the client's `beta` namespace, then `sessions`, then `events`. His fix is one character: add the underscore.

If the website traces its backend with OpenTelemetry, he can call `send_` from inside one of his own spans (timed records of operations). His span then contains the SDK span, which contains the Claude API span:

```ruby
tracer.in_span("summarize_issues") do
  # ... send the session event ...
end
```